**Delta pulls for Claude Academy enrollments: parameter and gotchas?**

Pass the largest `updated_at` you've read so far as `updated_at_gte`, and leave the sorting and page size alone. In Python:

```python
client = anthropic.Anthropic()

enrollments = client.organization.academy.enrollments.list(
    updated_at_gte="2026-10-08T18:04:10.250000Z",
    order_by="updated_at",
    order="asc",
    limit=1000,
)
```

The timestamp field is `UpdatedAt` in C# and Go, `updatedAt()` in Java and `updatedAt` in PHP.

The filter has three limits. Unchanged enrollments can come back again. Enrollments that left the list aren't reported. An enrollment might not be returned when its member rejoins the organization, or when an email address or course title changes. This Admin API endpoint is for Claude Enterprise organizations without HIPAA readiness enabled and needs a `read:academy` key.